The customer-escalation skill in Anthropic's customer-support plugin does not end with the escalation brief. Its final step tells Claude to offer follow-up actions once the brief is generated: posting it in a chat channel for the target team, updating the customer with an interim response, setting a follow-up reminder to check on the issue, or drafting a customer-facing update with the current status.